**Query parameters of List API Keys**

List API Keys, the Claude API's beta endpoint `GET /v1/organizations/api_keys`, accepts eight query parameters: `after_id`, `before_id`, `created_by_user_id`, `key_types[]`, `limit`, `principal_ids[]`, `status` and `workspace_id`. None of them is required. Three control paging (`after_id`, `before_id` and `limit`), and the other five filter which keys appear: by creator, key type, the user or service account the key acts as, status, and Workspace.